**Checking the sharing and scan status of users' skills**

An owner in a Claude Team or Enterprise organization can look up the sharing status, scan status, and metadata of skills and plugins that users built or shared. What those items contain stays out of view there, so this is a way to monitor status and not a way to read a user's skill. The place to look is Organization settings > Plugins & skills, on the "Inventory" tab.